**Adding a client ID to a trust policy without losing what is there**

Updating a trust policy with `aws iam update-assume-role-policy` overwrites the entire document. This matters in the Claude Office add-in's Bedrock setup when the role is already present and the admin has to make sure the app's client ID appears in the policy's `aud` condition, which checks the token's audience. The admin should first fetch the policy now in force and edit from that copy. Running `aws iam get-role --role-name ClaudeBedrockAccess --query Role.AssumeRolePolicyDocument` returns it for the `ClaudeBedrockAccess` role.